The Intermediate level of Anthropic's Prompt Engineering Interactive Tutorial, found in the anthropics/courses repository on GitHub, runs from Chapter 4 through Chapter 7. Chapter 4 is Separating Data from Instructions, and Chapter 5 is Formatting Output & Speaking for Claude. Chapter 6 is titled Precognition, which the tutorial glosses as Thinking Step by Step. Chapter 7, Using Examples, closes the level.